Most questions typed into a museum's visitor kiosk are easy: opening hours, where the café is, which floor has the fossils. On Claude Haiku 4.5 the developer kept token use down by allowing only a small reasoning budget. She wants the same thrift on Claude Haiku 5.5, which returns a 400 error for a `thinking` value of `{"type": "enabled", "budget_tokens": N}`.

The control to reach for is effort, set in `output_config.effort`, which determines how much Claude Haiku 5.5 thinks. In her Messages API requests she can either omit the `thinking` field or send:

```json
"thinking": { "type": "adaptive" }
```

Then she picks a lower effort level. At a lower level, Claude Haiku 5.5 thinks less and can skip thinking entirely on simpler requests, which suits kiosk traffic. The same choice applies to code that ran Claude Haiku 4.5 with no thinking at all to save tokens.